`default_config` and `configs` are two fields of an `mcp_toolset` entry, and they're where `defer_loading` goes for tools supplied by MCP servers through the Claude API's MCP connector. The `defer_loading` setting holds a tool out of the context window until the tool search tool discovers it. Set once in `default_config`, it covers the entire server. Set in `configs`, it applies tool by tool. Individual tool definitions aren't the place for the flag when the tools come through the MCP connector.